To see how members of Anthropic's DevRel team really configure Claude Code, a reader can browse a set of their personal setups, sorted so that every subdirectory covers a single kind of setup. The README there describes them as shared as-is and says they are not recommendations. This collection is called "Claude Code setups", and it lives in the `claude-code/` directory of anthropics/claude-code-playground on GitHub.